After retiring an identity provider, Chloe wants her team's chat bot to post which provider was retired, when, and by whom. She wonders what the Claude API sends back for her to use.

The Archive Federation Issuer endpoint, `POST /v1/organizations/federation_issuers/{federation_issuer_id}/archive`, returns a `FederationIssuer` object, the record of a registered external OIDC identity provider. An excerpt of an example 200 response:

```json
{
  "id": "fdis_01SDCCSbTxrXDpWc1phhtcfK",
  "archived_at": "2019-12-27T18:11:19.117Z",
  "archived_by_actor_id": "archived_by_actor_id",
  "name": "github-actions",
  "type": "federation_issuer"
}
```

The example's `id` begins with `fdis_` and its `type` is `"federation_issuer"`. It also contains `check_jti`, `created_at`, `created_by_actor_id`, `issuer_url`, `jwks`, `jwks_polling_disabled_at`, `max_jwt_lifetime_seconds`, `poll_status`, `updated_at` and `updated_by_actor_id`. Chloe's bot can read `name`, `archived_at` and `archived_by_actor_id`. The call requires an OAuth access token with the `org:admin` scope, not an Admin API key.